An HTTP status alone does not always distinguish failures when setting up a Slack channel for Claude Tag: four endpoint-specific errors share 403 and two share 404. To tell them apart, a client of the beta endpoint `POST /v1/organizations/claude_tag/slack_channels` reads the code in the response body at `error.details.error_code`. Error handling should also allow for the general HTTP errors of the Claude API, which any method can return.